**One cached prompt for a fleet of TypeScript triage agents**

Suppose many agents built with the TypeScript Claude Agent SDK triage repository issues under the same instructions. To have them all reuse one cached system prompt, give each the `claude_code` preset with identical `append` text, and add the flag that relocates per-user context to the first user message. Auto memory guidance moved there carries marginally less weight. The flag, available from `@anthropic-ai/claude-agent-sdk` v0.2.98, is `excludeDynamicSections`.

```typescript
import { query } from "@anthropic-ai/claude-agent-sdk";

const run = query({
  prompt: "Triage the open issues in this repo",
  options: {
    systemPrompt: {
      type: "preset",
      preset: "claude_code",
      append: "You operate Acme's internal triage workflow. Label issues by component and severity.",
      excludeDynamicSections: true
    }
  }
});

for await (const message of run) {
  // ...
}
```